400 `invalid_request_error` is the Claude API's Bad Request response. Its causes include malformed JSON in the request body, a missing required parameter, an invalid parameter type, and an empty `messages` array. The required parameters are `model`, `max_tokens` and `messages`. An example of an invalid type is a string sent where an integer is expected. This error is not retryable.